`schema_enforcement_failed` is a `stop_reason` value on Claude Opus 5.6 and Claude Sonnet 5.6. It arrives in an HTTP 200 response when the output never matches its schema. On Amazon Bedrock that same outcome is a 400 instead. A separate failure concerns the schema itself: on these two models, a structured-output or strict-tool schema that contains a keyword outside JSON Schema, such as `nullable`, returns 400.

The field to check in a 200 response:

```json
{"stop_reason": "schema_enforcement_failed"}
```